# How to Fit a New Skill into the Small Business Plugin

A skill produced by the build-agent skill has to connect to the rest of Anthropic's Small Business plugin (GitHub repository anthropics/knowledge-work-plugins). These steps follow `small-business/skills/build-agent/reference/skill_authoring.md`.

1. **Put the files in place.** Create `skills/<name>/` with the required `SKILL.md`, which holds frontmatter and numbered steps. Add `reference/<topic>.md` files only if there is detail to load on demand. Skip `tests/`: the plugin has no use for it, and a link to a missing one is a broken reference.

2. **Build the no-connector path.** A connector links the plugin to one of the owner's tools, and every skill must work with none of them. The reference treats this as mandatory because this audience has too much tool sprawl. Typical fallbacks are uploading a CSV or XLSX, pasting the text, forwarding the email, web research, or producing files for the owner to send manually. Describe the fallback in plain terms and do not apologize for it.

3. **Wire in the voice profile if the skill writes as the owner.** A draft step for an email, post, reply or letter must first read the shared voice profile, written in `SKILL.md` as the two-levels-up path to `shared/voice-profile.md`. List the new skill in that file's reader table so that a correction made once applies everywhere.

4. **Register with the router.** Add the skill to the routing table of `smb-router`, giving the trigger phrases the owner actually uses and any connector the skill requires. The connector field matters, since the router will not route to a skill whose required connector is unconnected.

5. **Offer a schedule for recurring work.** The reference says scheduling turns "a skill I could run" into "something that happens without me."